**Reading response fields that the Anthropic Java SDK does not model**

The Anthropic Java SDK deserializes each Claude API response into a Java class such as `Message`. A response can also carry undocumented properties. Calling `_additionalProperties()` on the response returns them as a `Map<String, JsonValue>`, keyed by property name.

A `JsonValue` can hold any JSON shape, so code that doesn't know the type in advance passes a `JsonValue.Visitor` to `accept()`. The visitor has one method per kind of value: `visitNull()`, `visitBoolean(boolean value)`, `visitNumber(Number value)`, `visitMissing`, `visitString`, `visitArray` and `visitObject`.

```java
import com.anthropic.core.JsonValue;
import java.util.Map;

// client is an AnthropicClient; params is a MessageCreateParams
Map<String, JsonValue> extra = client.messages().create(params)._additionalProperties();
JsonValue secret = extra.get("secretProperty");

String kind = secret.accept(new JsonValue.Visitor<>() {
    @Override
    public String visitNull() {
        return "null";
    }

    @Override
    public String visitNumber(Number value) {
        return "number";
    }
});
```

This visitor overrides two methods only. Every method left unimplemented delegates to `visitDefault`, and `visitDefault` throws unless it is overridden. If `secretProperty` arrives as a boolean, the call above therefore throws. Overriding `visitBoolean`, or supplying a `visitDefault` of your own, handles that case.

Documented properties have a separate route to their raw JSON. Each one has a method whose name begins with an underscore and which returns a `com.anthropic.core.JsonField`:

```java
JsonField<String> id = client.messages().create(params)._id();
```

The choice between the two routes depends on the property. An undocumented one is looked up by name in the `_additionalProperties()` map, and a documented one such as `id` is reached through its own prefixed method, `_id()`.